**Worked example: one question, one safe retry (Anthropic Go SDK, message threads beta)**

The goal is to ask a question on a message thread, a conversation that the server stores, and retry once without duplicating the question.

First comes the thread. `client.Beta.Messages.NewThread` accepts what `New` accepts and sends nothing until the first turn, so no request happens here.

```go
thread := client.Beta.Messages.NewThread(anthropic.BetaMessageThreadCreateParams{
	Model:     anthropic.ModelClaudeSonnet5_6,
	MaxTokens: 1024,
	System:    []anthropic.BetaTextBlockParam{{Text: "You are a concise assistant."}},
})
```

The turn holds only its new message. Recording the length of `thread.Messages()` beforehand makes the retry decision possible.

```go
params := anthropic.BetaMessageThreadSendParams{
	Messages: []anthropic.BetaMessageParam{anthropic.NewBetaUserMessage(anthropic.NewBetaTextBlock("What is a goroutine?"))},
}

before := len(thread.Messages())
first, err := thread.Send(ctx, params)
if err != nil {
	if len(thread.Messages()) > before {
		first, err = thread.Send(ctx, anthropic.BetaMessageThreadSendParams{})
	} else {
		first, err = thread.Send(ctx, params)
	}
}
```

The first branch handles a failure in which the thread kept the question. A longer message list is the sign of that, and the retry is a `Send` without messages, since resending would put "What is a goroutine?" in the conversation twice. The second branch handles a failure that left the list unchanged, where the identical call is made again. A failed `SendStreaming` is judged by the same length check.

This example sets no per-call values beyond the message. A call that did have them would need them passed again on the retry, as is true after any failed call or broken stream.